Before Claude Tag can reach Jira or Confluence on Atlassian Cloud, an admin needs a secret to paste into the connect form, and Atlassian reveals that secret only once. It should therefore be stored somewhere retrievable as soon as it appears. The admin generates it while logged in as Claude's dedicated Atlassian account, on the page at id.atlassian.com/manage-profile/security/api-tokens. This secret is the API token that the Jira & Confluence connector uses as its credential.